**A first analysis within 15 minutes**

Within 15 minutes was the typical time for the first analysis of a CI incident at Anthropic, according to CI engineer Sachin Malhotra's article of August 18, 2026. Among recent incidents that had a situation report, he said, every first report was written by Claude. The product doing this work was Claude Tag, which at that date had been the company's on-call first responder for CI/CD failures for several months.